Kenji's tutoring prototype makes one call to Claude through the Claude Agent SDK's `query()` generator and reads the results. He now wants a back-and-forth with the learner over many turns, and he wants to see how a conversation can be kept for later. His own bookkeeping code for this is getting tangled.

The Hello World V2 demo in Anthropic's claude-agent-sdk-demos repository covers this ground. It contains examples for the V2 Session API, whose names follow the pattern `unstable_v2_*`. Where `query()` is a single generator, the V2 Session API splits the work into separate `send()` and `stream()` calls. The examples show multi-turn conversation and session persistence patterns.

Kenji clones the repository, opens the Hello World V2 directory and follows its README. The demo is intended for local development only and should not be deployed to production or used at scale.